**Matching Claude API request settings to how a loop reads tool calls**

Some Python agent loops grab only the first tool request in a reply from `claude-opus-5-6`, while others walk through all of them. The request differs accordingly. A loop that handles several `tool_use` blocks at once sends no `tool_choice` argument. One that extracts a single block through `next(block for block in response.content if block.type == "tool_use")` includes a `tool_choice` of type `"auto"` on each request, with `disable_parallel_tool_use` set to `True`. Both forms appear below for the Anthropic Python SDK, where `client`, `tools` and `messages` are your client, tool definitions and history.

```python
# Loop that processes every tool_use block
response = client.messages.create(
    model="claude-opus-5-6",
    max_tokens=1024,
    tools=tools,
    messages=messages,
)

# Loop that processes only the first tool_use block
response = client.messages.create(
    model="claude-opus-5-6",
    max_tokens=1024,
    tools=tools,
    tool_choice={"type": "auto", "disable_parallel_tool_use": True},
    messages=messages,
)
```